A musician who completed an Anthropic research survey in November 2026 wanted to see what had been stored from it, and perhaps have it erased. She did not know where to begin.

The survey ran on Anthropic Interviewer, the research survey tool on consumer products such as Claude Free, Pro and Max. For sessions completed on or after September 29, 2026, participants may have rights over their Study Participation Data, meaning their responses, survey or study metadata, associated account data and participation metadata. Examples are the right to access the data and the right to delete it. Whether she has these rights depends on where she lives. Anthropic's Privacy Policy explains the rights and how to exercise them, and she can also contact Anthropic.